A supervising attorney reviewing a student's memo needs a quick way to see which citations to check first. The origin tag on each citation is described as the fastest such signal, which is why the tags must never be stripped or collapsed. Priority goes to citations whose tag contains `verify`, such as `[model knowledge — verify]`, on the stated ground that they carry more fabrication risk than tool-retrieved ones. Both points are the position of the `/legal-clinic:memo` skill in the legal-clinic plugin of Anthropic's claude-for-legal GitHub repository.